**Q: How does Anthropic's small-business plugin handle passports, government IDs and I-9 paperwork?**

It never reproduces them. The plugin's shared personal-data file, `small-business/shared/personal-data.md` in the GitHub repository anthropics/knowledge-work-plugins, puts government ID and passport images or numbers on its list of fields that appear in no output. The ban covers both the picture of the document and the number on it. The same entry also bars "anything from an I-9," the US employment eligibility form, so no content from that form is carried over. The restriction applies to chat, HTML artifacts, Notion or Canva pages, spreadsheets, CRM notes, draft emails and log lines alike.